Per-message `effort` lives in the `output_config` of a system message and needs the beta `mid-conversation-output-config-2026-07-01`. Ten models support it: Claude Fable 5.2, Mythos 5.2, Fable 5.1, Mythos 5.1, Opus 5, Opus 5.6, Sonnet 5.6, Opus 5.5, Sonnet 5.5 and Haiku 5.5, with narrower lists on some platforms. Thinking has to be on for the last two. Claude Sonnet 5.5 answers with a 400 when thinking is `between_tools`, and Claude Haiku 5.5 does so when it is `disabled`.